Tomás wrote a small cleanup script for his game studio to remove a callback address from their Claude organization. He checked the URL letter by letter, yet the Claude API answers `404`, as though the route had never been built.

His script calls Delete Organization Webhook Endpoint, `DELETE /v1/organizations/webhooks/{webhook_endpoint_id}`, and it sends no beta header. Every request to this method must include `anthropic-beta: webhooks-2026-10-07`. Without that header the response is `404`, exactly as if the API did not exist, which is why the failure looks like a wrong path.

The fix is one added line in his curl command:

```bash
    -H 'anthropic-beta: webhooks-2026-10-07' \
```

If the `404` remains after that, Anthropic may not yet have turned organization webhook endpoints on for the studio's organization, which produces the same status.